**Q: There's a "Location metadata" switch in Claude Desktop. Does that mean Claude is being told what city I'm in?**

No. Claude Desktop on third-party platforms (3P) doesn't tell Claude your city or region, and that holds whether the **Location metadata** switch is on or off.

The piece of information involved is your time zone. The app tells Claude each user's time zone so that Claude can work with that person's dates and times. In Claude Desktop 20.10192.0 or later, the **Location metadata** switch in **Settings > Privacy** lets you keep the time zone from Claude. In a task or a Code session on your computer, Claude can still find out the time zone from the computer's clock.